A Windows C++ app that records Zoom meetings to local MP4 files through the Zoom Meeting SDK needs three includes. The Zoom plugin's local recording guide, part of the meeting-sdk skill in the anthropics/knowledge-work-plugins repository, lists one header for the meeting service, one for recording and one for participant control. Their exact names, in that order, appear below.

```cpp
#include <meeting_service_interface.h>
#include <meeting_service_components/meeting_recording_interface.h>
#include <meeting_service_components/meeting_participants_ctrl_interface.h>
```